# Troubleshooting: the Claude Approvals check is missing, neutral, or failing on coverage

These symptoms occur under an enforced Claude Approvals policy (`.claude/approvals.yml`). A rule *covers* a changed file when its `paths` match the file, its `mode` is `enforce`, and it has a `verdict`. A *protected file* is one that controls how pull requests are reviewed, such as the policy file itself.

**No check shows up, or it ends neutral with the title "Nothing ran, not blocking: no file is covered".**
None of the changed files is covered by a rule. Normally no check appears at all. The neutral result is what normally happens when GitHub requires the check on the default branch, and GitHub treats it as passing.

**Some changed files carry no requirement.**
No rule covers those files, so Approvals sets requirements only for the covered ones. It can still ask for one person on a protected file.

**The check fails with a title like No rule applies to "src/app.go".**
Rules cover that file, but the `if` condition is false in every one of them, and the file isn't protected.

**Claude comments that Approvals did not run.**
The pull request moves a file between a covered path and an uncovered one. If GitHub requires the check, you can merge only with permission to bypass that requirement.

**Fix for all four.** Cover every path with rules in the root policy file that have no `if` key. The starter policy's first rule does this:

```yaml
rules:
  - purpose: "A change takes two people. When Claude's review passes, one is enough and Claude approves."
    paths: ["**"]
    verdict: { claude: comments, seats: 2 }
    override:
      - { if: "claude/code_review = pass", verdict: { claude: approves, seats: 1 } }
```

The rule itself omits `if`; the only condition sits inside `override`. Merge the change into the default branch, because Approvals reads policy files from there.